**I have a session name and a token. What calls actually get my Linux app into a Zoom Video SDK session?**

Two calls, as the GTK example in the partner-built Zoom plugin (anthropics/knowledge-work-plugins) shows in its `on_join_clicked` handler. First it fills a `ZoomVideoSDKInitParams` with `domain` set to `"https://zoom.us"` and passes it to `initialize`. Next it builds a `ZoomVideoSDKSessionContext`, sets `sessionName` and `token` from the text of the window's `m_sessionEntry` and `m_tokenEntry` fields, and passes the context to `joinSession`:

```cpp
ZoomVideoSDKInitParams params;
params.domain = "https://zoom.us";
m_sdk->initialize(params);

ZoomVideoSDKSessionContext context;
context.sessionName = m_sessionEntry->get_text().c_str();
context.token = m_tokenEntry->get_text().c_str();
m_sdk->joinSession(context);
```